**Web page fetches that run without a prompt in Claude for Government**

By default in Claude for Government, Claude fetches web pages in Claude Desktop's Chat and Cowork without asking first, while Code sessions go by the usual Claude Code permission rules. A member who wants tighter control can change their own **Web fetch** choice to Always ask or Blocked, provided they run Claude Desktop 5.11492.0 or later. To demand approval for every fetch in Claude Desktop and Claude Code, an administrator turns on **Require approval for each fetch** on the **Config** page.